Two Python workers at a cocktail-recipe app hold the same ingredient data, and a unit test confirms that their dictionaries are equal. Still, requests from one worker never reuse what the other sent to Claude.

Equality of data is not what Claude prompt caching compares. It matches the exact bytes of the rendered prompt prefix, so a reordered JSON key counts as a change. Two habits produce such differences: calling `json.dumps(d)` without `sort_keys=True`, and iterating over a `set`.

```python
import json

# Non-deterministic
text = json.dumps(ingredients) + "\n".join(garnish_set)

# Deterministic
text = json.dumps(ingredients, sort_keys=True) + "\n".join(sorted(garnish_set))
```

In the second form the keys and the set members come out in a fixed order. The same data then yields the same bytes ahead of the `cache_control` breakpoint, the marker showing where the cached prefix ends.